**Q: To keep pull request comments manageable, I'm about to add "be conservative" to my Claude Opus 5 review prompt. Good idea?**

Leave it out. Claude Opus 5 might take "be conservative" literally and report less, and the same goes for "only report high-severity issues." The review can then come back shorter because findings were held back.

Split the job in two. In the review prompt, ask Claude Opus 5 to report everything it finds:

```text
Review this diff and report every issue you find.
```

Then filter that list in a separate pass, which is where you decide what gets posted on the pull request. You still end up with a manageable set of comments, and they are selected from the model's complete findings.